### `Cloud gateway session expired` in Claude Code

Users who signed in to Claude Code through a Claude apps gateway can see this line:

```text
Cloud gateway session expired — run /login to reconnect.
```

It means the gateway session stored on the machine has expired and couldn't be renewed, or the gateway has stopped accepting it, for example after the gateway's JWT secret is replaced. If the line shows when you start `claude` interactively, the session has opened signed out of the gateway. It can also appear mid-session when the credential expires and renewal fails. Run `/login` and complete the browser sign-in.